Cleanup of an older Opus request depends on its version. On Claude Opus 4.6 code, delete any thinking budget and omit `top_k`, `top_p` and `temperature`. On Claude Opus 4.5 or 4.1 code, do the same and also make sure that `messages` (`Messages` in C# and Go) doesn't finish on a prefilled assistant turn. These edits are needed because Claude Opus 5.6 rejects those settings, and a Messages API request that keeps them can return a 400 error.